`messages.parse(stream=...)`, `compaction_control` and `isinstance` checks against `Stream` or `AsyncStream` are three call patterns affected by the `anthropic` Python SDK upgrade from 0.x to 1.x. The first is a `.parse(` call that passes `stream=`. The second marks client-side compaction in the tool runner. The third counts when the check is aimed at message streams. Unrelated matches, such as `urllib.parse` or a pydantic `.parse_obj`, are left alone.

```bash
rg -n -F -e ".parse(" -e compaction_control -e "isinstance("
```